`netsuite-suiteskills-onboarding` is the orientation skill in NetSuite SuiteSkills, a plugin in the Claude marketplace. It is used to orient a user to SuiteSkills or to a connected NetSuite. The plugin's listing gives the situations that call for it: the user asks to get started, asks "what can I do," says they just connected, asks which skills are available, or asks where to start.